An Organization Admin at a hiking-route planner has a registered encryption key and is clicking through the Claude Console, unsure where to hook it up. The control sits on the Data retention page, at platform.claude.com/data-controls/retention. To attach the customer-managed key (CMEK), the company-held key that Anthropic encrypts Claude Platform data with:

1. Open the page and select the workspace at the top.
2. Choose the key under **Encryption key** and save.

The route planner's workspace uses Anthropic-managed storage, so nothing else is left to do. A workspace meant to use customer-owned storage, meaning the company's own bucket, has an earlier step: a storage destination must first be connected to the organization under **Storage destinations**. The admin should confirm the workspace and the key before saving, because an attached key can't be detached or swapped.